**One enforced limit changes the label**

Restricting either what your customers can tell Claude or what they can receive from it is enough to move an offering into a different class on Claude Platform. The restriction has to be reliable and enforced by your product, and it can cover one side or both. An offering restricted this way is non-promptable. Where neither side has such a limit, so that customers instruct Claude in an open-ended way and get open-ended results, the offering is promptable.